**Why `/v1/` shows up twice in a Messages URL on Google Cloud**

Seeing `/v1/` twice in one address is normal with Claude Models on Google Cloud (Anthropic managed). The first belongs to the base URL, and the second starts the ordinary Claude API path appended to it. For project `my-project-id` and workspace `wrkspc_01AbCdEf23GhIj`, a Messages API call goes here:

```text
https://claude.googleapis.com/v1/projects/my-project-id/locations/global/workspaces/wrkspc_01AbCdEf23GhIj/invoke/v1/messages
```

Everything through `/invoke` is the workspace-scoped base URL, served from `claude.googleapis.com`, which replaces `https://api.anthropic.com`.